**What launch-your-agent puts in v0**

The interview guide of launch-your-agent, a Claude Code skill for building on Claude Managed Agents, scopes work into versions instead of gatekeeping primitives. An MCP connector, vault, memory store, custom tool, document or custom skill, schedule, or even a multiagent setup belongs in v0, the first version, under two conditions. The core job must not work without it, and it must be wireable now, for example because the credential is on hand. Other wants go into the NEXT-DIRECTIONS plan as v1, v2 and so on, each listed with its mechanism.